**`thread_limit_error`. Only a few dozen agents were active at the time. Why did my workflow run die?**

That error concerns the cumulative count, not how many agents were active. In Claude Managed Agents (dynamic workflows, beta), a workflow is the program an agent writes to run other agents, and it can start at most 1,000 agents over the whole life of its run. When it asks for more, the server doesn't start another agent, and the run ends with `thread_limit_error`.

Counting the run's threads won't give you the number of agents started. The server can run a failed agent again on a new thread, so a run might show more than 1,000 threads.